A newsroom's engineer, Olu, runs a Model Context Protocol (MCP) server that exposes story drafts as resources. Reporters add and remove drafts all day, and the editors' client re-requests the whole list on a timer just to notice new ones.

MCP specification 2026-07-28 offers the list changed notification for this. A server that declared the `listChanged` feature of its `resources` capability SHOULD send `notifications/resources/list_changed` when its set of available resources changes. The recipients are clients that have opened a `subscriptions/listen` stream with `resourcesListChanged: true`.

```json
{
  "jsonrpc": "2.0",
  "method": "notifications/resources/list_changed",
  "params": {
    "_meta": {
      "io.modelcontextprotocol/subscriptionId": "listen-1"
    }
  }
}
```

Olu therefore has two changes to make: his server declares `listChanged`, and the editors' client opens the stream with that flag set to `true`.